**My onboarding job can add a new workspace to our telemetry destination, but I also want it to check which workspaces are already on there. Same permission?**

No, reading the membership is a separate IAM action on Claude Platform on AWS. `GET /v1/organizations/telemetry_destinations/{id}/workspaces` requires `ListAccountTelemetryDestinationWorkspaces`, which is account-scoped and needs `Resource: "*"`.

The change operations use `/v1/organizations/telemetry_destinations/{id}/workspaces/{workspace_id}`: `POST` requires `AddTelemetryDestinationWorkspace`, and `DELETE` requires `RemoveTelemetryDestinationWorkspace`. Those two apply to the workspace in the route, and only when the destination's **Workspaces** option is set to **Selected**. If the job should also detach workspaces later, it needs the Remove action too.